Staying on top of a helpdesk's performance is the purpose that one Claude marketplace listing gives for its plugin. That listing calls the product a "support intelligence layer" and presents it as something that becomes a native part of the user's AI workflow. The product in question is Unthread, listed at claude.com/marketplace/plugins/unthread.